**Decision Guide: Does Lukka Prediction Markets Data MCP Fit the Job?**

Lukka Prediction Markets Data MCP is a connector in the Claude marketplace. It gives Claude prediction market intelligence that has been normalized, or put behind one common interface, across several venues including Kalshi and Polymarket. The questions below help match it to a piece of work.

**Is the work one of the typical uses?** The listing names five:

- finding which markets exist on a given topic
- comparing implied probabilities, the likelihoods that prices suggest, across venues
- tracking how a market's pricing moved
- measuring trends in open interest (outstanding positions) and volume
- using market-implied odds as a signal alongside other research

Work that resembles any of these falls within what the connector covers: market discovery, classification, pricing, open interest and volume.

**Does the work require only reading data?** Access through the connector is read-only, so it suits retrieval and analysis.

**Does the origin of the data matter?** The provider is Lukka, a digital-asset data company that serves institutional clients. Its listing says that the prediction market data exposed to Claude is the same data behind Lukka's commercial products.

**Is information about the venues themselves needed?** Four attributes accompany each venue: its Lukka VASP identifier (Lukka's identifier for that venue), its classification, its jurisdiction and its quality grade. A researcher comparing odds from two platforms can therefore also see how each platform is classified and graded.